**Before deleting earlier turns in application code**

A developer wants to drop stale tool output from early in a Claude API conversation to save tokens. Doing so on the client has up to two side effects. The first always occurs: the prompt cache is broken from the changed turn forward. The second depends on the model: thinking produced after the changed turn becomes invalid. Models with that second behavior are those that run the preserved-thinking check, so the pruning logic must be conditional on whether the target model is one of them.